**Scoped blocks carry refusal fallback state in C# and Python**

Most Claude SDKs attach refusal fallback state to a request as an option, but C# and Python use a block instead. A C# developer writes `using (state.Use())` around the call, having made the object with `BetaFallbackState.Create()`. A Python developer writes `with state:`, having made it with `BetaFallbackState()`. In both languages the object is the state for the client-side refusal fallback middleware (beta), named `BetaRefusalFallbackHandler` in C# and `BetaRefusalFallbackMiddleware` in Python, which retries refused Claude requests on a fallback model.